`web_fetch` and `web_search` are the two tools that give a Claude Managed Agents (beta) research agent access to the web. They belong to the `agent_toolset_20260401` toolset and are enabled explicitly, by name, in its `configs` list. The accompanying `default_config` sets a `permission_policy` of type `auto`. With the Python SDK, the following value is passed to `client.beta.agents.create(...)`:

```python
tools=[{"type": "agent_toolset_20260401",
        "default_config": {"permission_policy": {"type": "auto"}},
        "configs": [{"name": n, "enabled": True} for n in ("web_fetch", "web_search")]}]
```